A `models` entry in the Claude apps gateway's `gateway.yaml` gets no automatic 1M context option in Claude Desktop's model picker in two cases. The first is when an upstream (an inference destination) that can serve the entry maps it to a model without 1M support, even an upstream reached only on failover. The second is when neither its `id` nor any `upstream_model` value names a Claude model, as with this alias routed to an application inference profile ARN:

```yaml
models:
  - id: corp-sonnet
    upstream_model:
      bedrock: arn:aws:bedrock:us-east-2:123456789012:application-inference-profile/sonnet-5-prod
```